A freelance video editor cuts highlights for several clients and loses track of which batches he has started. He wants to begin a new batch, look back over earlier ones, inspect one closely, and pull down a finished piece, all while working in Claude.

The Restream plugin for Claude has four clip tools, three of them named around a clips project:

```
create_user_clips_project
get_user_clips_project_details
list_user_clips_projects
create_user_clip_download
```

Read against his list, `create_user_clips_project` corresponds to the new batch, `list_user_clips_projects` to the look back, `get_user_clips_project_details` to the close inspection, and `create_user_clip_download` to the download.

These tools sit behind a capability that the plugin's marketplace listing describes: turning event recordings, stored videos or public video URLs into shareable clips, browsing the generated clips, and downloading them.